**I've run bag-of-words classifiers for years. Where would Claude actually beat one on support tickets?**

One clear case is when your classification rules rest on semantic understanding, that is, on what a ticket means rather than which words it contains. Traditional machine learning (ML) approaches often depend on bag-of-words models or simple pattern matching. Claude excels at applying the underlying rule when a class is defined by conditions instead of by examples.

Suppose your "Service cancellation" class is defined as "the customer wants to end the service." A ticket that says "please don't cancel my service, I only want to change plans" shares vocabulary with that class but fails the condition. If many of your classes are written as conditions like this, Claude is preferable to traditional ML for ticket routing.